**My pagination loop stops when a page has fewer items than `limit`. With the enforcement status filter on the Claude API's user profile list, I seem to be missing profiles. Why?**

The stopping condition is the problem. When `enforcement_status[]` is set on `GET /v1/user_profiles`, the service examines a bounded number of profiles per request. A page can therefore contain fewer than `limit` profiles, or even zero, and still come with a `next_page` cursor pointing to more.

A short page or an empty `data` array does not signal the end. The only sign that the listing is complete is a `next_page` of null. Change your loop so that it keeps sending each `next_page` value as the `page` parameter, however many profiles the last response held, and exits only on null.